A researcher named Chen needs the written record of one particular Zoom focus session, and his team never set up automatic notifications for finished recordings. He has the meeting's identifier and an access token.

The Recording & Transcription guide in the Zoom plugin, a partner-built Claude plugin in Anthropic's knowledge-work-plugins repository, shows an alternative to the webhook: getting the transcript through the REST API. The app calls `GET https://api.zoom.us/v2/meetings/{meetingUuid}/recordings` with a Bearer token, finds the entry in `recording_files` whose `file_type` is `TRANSCRIPT`, and downloads it:

```javascript
const encodedUuid = encodeURIComponent(encodeURIComponent(meetingUuid));

const response = await axios.get(
  `https://api.zoom.us/v2/meetings/${encodedUuid}/recordings`,
  {
    headers: { 'Authorization': `Bearer ${accessToken}` }
  }
);

const transcriptFile = response.data.recording_files.find(
  f => f.file_type === 'TRANSCRIPT'
);

if (transcriptFile) {
  return await downloadTranscript(transcriptFile, meetingUuid);
}
```

The download runs only when such an entry exists; `downloadTranscript` requests the file's `download_url` with the same token.